Get Project Usage returns names for `chan_` project IDs in Claude Platform's Usage and Cost Analytics API (beta header `analytics-usage-cost-2026-08-24`), but not for all of them. Its `project_name` field is `null` for a private project, a deleted project, or a project with no name. The SDKs differ in how they show this:

| Language | Field | Empty value |
| --- | --- | --- |
| Python | `project_name` | `None` |
| Ruby | `project_name` | `nil` |
| Java | `projectName` | `Optional.empty()` |
| Go | `ProjectName` | `""` |

PHP names the field `projectName`, and C# names it `ProjectName`.